Effort levels (`low`, `medium`, `high`, `xhigh`, `max`) are calibrated, which is why they come ahead of prompt wording when steering Claude's adaptive thinking, the behavior where Claude chooses per request whether to think. Prompts react to exact words. When one phrasing does nothing, try a more direct one. Asking for less thinking can lower quality on tasks that need it. On Claude Fable 5.2, Claude Sonnet 5.5, and Claude Haiku 5.5, a prompt doesn't reliably reduce thinking, so lower effort there instead.